`.addBeta()` in Java, `.add_beta()` in Rust, `Betas` in C# and Go, and `betas` in the other Claude SDKs all do the same job for computer use: they pass the beta header that an earlier tool version requires. A request using `computer_20251124` passes `computer-use-2025-11-24`, one using `computer_20250124` passes `computer-use-2025-01-24`, and the call goes through the SDK's beta namespace. The header is there for the computer use tool alone. Bash or text editor tools in the same request don't need it.